# Design Note: A Model Record Built on the Claude API's Get a Model Endpoint

**Goal.** An internal tool displays one record per Claude model, filled from the beta endpoint `GET /v1/models/{model_id}`.

**Record shape.** The endpoint returns a `BetaModelInfo` object, and the record mirrors the top-level fields of its example response. The tool groups them for display:

- Identity: `id`, `display_name`, `line` and `type` (whose value is `"model"`)
- Status and dates: `lifecycle`, `created_at`, `deprecated_at` and `retires_at`
- Token fields: `max_input_tokens` and `max_tokens`
- Other: `allowed_fallback_models`, shown as an array, and `capabilities`

**Nested capabilities.** The tool keeps `capabilities` as a tree rather than a flat list, because several entries in the example contain sub-entries with `supported` flags of their own. `context_management` holds `clear_thinking_20251015`, `clear_tool_uses_20250919` and `compact_20260112`. `compaction` holds `summarize`. `server_tools` holds `code_execution` and `web_search`. Flattening by name would also cause a collision, since `code_execution` appears both directly under `capabilities` and under `capabilities.server_tools`.

**Error handling.** When a request fails, the tool logs the HTTP status and, when present, the value of `error.details.error_code` from the response body. Two codes are specific entries for this endpoint, `organization_on_hold` and `claude_code_key_creator_not_member`, and each comes with status 400. A default branch handles everything else, because the endpoint can also return the Claude API's general HTTP errors.